**"Prompt v1" in the Claude with Amazon Bedrock course**

"Prompt v1" is the first version of the AWS code prompt that the Claude Academy course "Claude with Amazon Bedrock" evaluates. It is a Python f-string template assigned to a `prompt` variable:

```python
prompt = f"Please provide a solution to the following task: {task}"
```

The `{task}` placeholder receives the description of the task to be solved. The course begins with a template this plain because a simple first version keeps the work manageable when developing a prompt for evaluation.